**Briefing: Speed Techniques for Claude Code Hooks in the plugin-dev Toolkit**

The advanced hook reference in the plugin-dev toolkit's hook-development skill (anthropics/claude-plugins-official) offers several ways to keep validation fast.

**Independent hooks.** The reference states that hooks run in parallel and should therefore be designed not to depend on one another. Its example attaches three hooks to `PreToolUse` with matcher `"Write"`: command hooks running `bash check-size.sh` and `bash check-path.sh`, each with timeout 2, and a prompt hook reading "Check content safety" with timeout 10. All three run simultaneously, which reduces total latency.

**Cached results.** A command hook can store its verdict per file. The file path is hashed with `md5sum` to name the cache file, and a result younger than 300 seconds (5 minutes) is printed back before exiting 0:

```bash
cache_key=$(echo -n "$file_path" | md5sum | cut -d' ' -f1)
cache_file="/tmp/hook-cache-$cache_key"

if [ -f "$cache_file" ]; then
  cache_age=$(($(date +%s) - $(stat -f%m "$cache_file" 2>/dev/null || stat -c%Y "$cache_file")))
  if [ "$cache_age" -lt 300 ]; then  # 5 minute cache
    cat "$cache_file"
    exit 0
  fi
fi
```

When no fresh entry exists, the hook validates and saves its result, such as `{"decision": "approve"}`, to the cache file.

**A quick check beside a deeper one.** Multi-stage validation places a command hook (a script) and a prompt hook (an LLM prompt) in one `PreToolUse` entry with matcher `"Bash"`. The command hook runs `bash ${CLAUDE_PLUGIN_ROOT}/scripts/quick-check.sh` with timeout 5, and the prompt hook uses "Deep analysis of bash command: $TOOL_INPUT" with timeout 15. The script exits 0 immediately for commands matching `^(ls|pwd|echo|date|whoami)$` and exits 0 for other commands too, leaving those to the prompt hook's analysis.